A subagent's thread stream is the only place where Claude Managed Agents delivers that subagent's live previews, the text fragments sent while the model generates. A child thread's previews are never cross-posted to the session-level stream, which previews the primary thread alone. The client therefore opens `GET /v1/sessions/{sid}/threads/{tid}/stream` for the subagent's thread with `event_deltas[]` set. Every connection opened this way needs a separate accumulator instance, the component that gathers fragments into running text.